`workflow_run_phase_id` is the field by which a phase event in Claude Managed Agents (beta) identifies its phase, a stage of a workflow run (the execution of a program the agent wrote to run many agents). Its value is an `id` from the `phases` list of the run's `workflow_run.created` event, though the API gives no guarantee of that match.

```json
{
  "type": "workflow_run.phase_started",
  "id": "sevt_01def...",
  "workflow_run_id": "wrun_01J8XkN5uT3vHpLqRfWdY2",
  "workflow_run_phase_id": "wrph_01Kd3a1f3",
  "processed_at": "2026-10-09T14:01:46Z"
}
```